Repository skills in Claude Managed Agents are skills loaded from `.claude/skills/` in a mounted GitHub repository, and they act as instructions to the agent. That puts them inside your trust boundary. Whoever can commit to the repository can add or edit this content, whether through a merged external pull request, a compromised dependency or an ordinary contributor's change. The platform loads it at session start, with no review step.